An intern at a robotics lab is finishing her placement and wants to disconnect the coding assistant on her laptop from the lab's organization. She assumes a sign-out touches only the lab login and leaves her other setup alone.

The lab manages Claude Code through the Enterprise Admin Console, and the sign-out command runs in the terminal:

```bash
claude auth logout
```

Its reach is wider than she expects. The command signs her out of all accounts in Claude Code, not only the lab's organization. It removes her saved MCP server logins and plugin secrets. It also deletes the stored copy of the organization's console settings.

After she signs out, the lab's console settings don't apply to Claude Code on that computer. Before running it, she should note which MCP servers and plugins she uses, because their saved logins and secrets will be gone.